After a deploy restarts its backend, a warehouse inventory tool reconnects to its agent and hears nothing. The agent had just asked the backend to look up a stock count.

This is a deadlock in Claude Managed Agents. The event stream dropped while a tool call awaited the client's resolution. The session idled, the client reconnected, and nobody answered. It can happen with a pending `agent.tool_use`, `agent.mcp_tool_use` or `agent.custom_tool_use` event.

The answer depends on the call. A call whose `evaluated_permission` is `ask` needs `user.tool_confirmation`. A custom tool's call, like the stock lookup, needs `user.custom_tool_result`.

Since the stream has no replay, the backend finds the pending call itself. On every connect or reconnect it opens `GET /v1/sessions/{id}/events/stream`, fetches `GET /v1/sessions/{id}/events` and dedupes by event ID. It then sends the missing resolution.